Buyer's counsel reads item 1 on a seller's list of customer agreements and wants to open the actual document, but the entry gives only a title and a date. He emails the seller's lawyer to ask where it is stored.

The material-contract-schedule skill in the corporate-legal plugin (anthropics/claude-for-legal) addresses this before the material contracts schedule goes out. Its pre-delivery cross-check requires every entry to carry a VDR cite, a reference to the document's place in the deal's data room, so that buyer's counsel can find the underlying document. The skill's sample format puts the cite on the entry's last line:

```markdown
1. [Agreement Title], dated [date], between [Target] and [Counterparty].
   [Brief description if the format calls for it.]
   [VDR: path]
```

The VDR reference comes from the diligence inventory. When a field is missing, the skill tells Claude to flag it and not guess.